The "FINAL STEP" section of the canvas-design skill (skills/canvas-design/SKILL.md in Anthropic's GitHub repository anthropics/skills) tells Claude to take a second pass once the canvas has been created. The skill produces visual art as .pdf or .png files from a design philosophy written first as a .md file. In this closing step Claude is to go back to the code and refine and polish further, so that the piece becomes "a philosophically designed masterpiece."